The two owners of a bakery preorder service want different things from their Claude connector. One wants newcomers signed in with no stop along the way, and the other wants them to see the shop's site first.

Signing in with Claude, currently in beta, allows either design. When a logged-out person arrives with `idp_hint=claude`, the parameter that Claude adds after a click on **Continue with Claude**, the authorization server can redirect straight to Claude's approval page. It can instead show an optional Continue with Claude page first, which suits the owner who wants the site seen.

One rule holds whichever owner wins. The server saves Claude's authorization request on arrival and acts on the parameter only once for each saved request, so that a customer can't get stuck in a redirect loop.